**Q: I cloned Anthropic's riv2025-long-horizon-coding-agent-demo. How do I get the agent to build my own app instead of the default Canopy one?**

This archived repository, built for the AWS re:Invent 2025 demo and no longer maintained, runs an autonomous agent that builds full-stack applications from GitHub issues. Its CLAUDE.md gives four steps for a new project:

1. Create `prompts/{project-name}/BUILD_PLAN.md` with the full specification.
2. Optionally add `EXAMPLE_TEST.txt`, `DEBUGGING_GUIDE.md` and `system_prompt.txt` to that folder.
3. Rebuild and push the Docker image, because the prompts are baked into it.
4. Launch the agent with your project name:

```bash
make launch PROJECT_NAME={project-name}
```

Only `BUILD_PLAN.md` is required. The other three files supply example test patterns, project-specific debugging tips and a project-specific system prompt.